**Release status of OpenTelemetry traces on the Claude Platform**

OpenTelemetry traces on the Claude Platform were available in public beta when Anthropic announced them on October 14, 2026. The feature lets developers send traces from Claude Managed Agents, the Messages API, and Anthropic SDKs to any OpenTelemetry tool, so that they can follow each step their agents take. Anthropic pointed developers to its docs for getting started.